Catching a Claude prompt caching regression takes something that keeps watching, since broken caching raises the bill and nothing else. One manual glance at a response covers only that moment. Two lasting options exist. The first is ongoing monitoring of the `usage` fields that Claude API responses return. The second is a test that repeats an identical request and requires the repeat to be served partly from cache, which is the assertion `cache_read_input_tokens > 0`. In Python, where `response` is the second reply:

```python
cached = response.usage.cache_read_input_tokens
assert cached > 0
```